**Checklist: before you send `project_ids[]` to the Compliance API**

Go through these four checks before calling `GET /v1/compliance/apps/sessions/remote`, the Compliance API list of sessions that run in the cloud, with a project filter. Each failed check produces a 400 `invalid_request_error` that a plain retry will not clear.

1. **Every value is a real project ID.** One bad entry fails the request with `project_ids[] holds a value that is not a valid project id.`

2. **The neighbouring filters are right.** Count the `organization_ids[]` values, because the project filter demands exactly one. Remove `user_ids[]` if it is present, since the two filters cannot be combined. A request that satisfies both rules has this shape:

   ```text
   GET /v1/compliance/apps/sessions/remote?organization_ids[]=<organization ID>&project_ids[]=<project ID>
   ```

3. **The projects belong to the new projects experience.** Classic projects are not accepted. Sending the ID of one returns `project_ids[] does not take this kind of project yet. Each session names its project in claude_project_id.`

4. **The projects hold no more than 5,000 sessions between them.** The count is the total across all the projects named in the request. Above it, the API reports that the projects have too many sessions to list by project. Naming fewer projects is one fix. When the request names a single project, the second sentence of the message begins `List without project_ids[]`.

**Fallback for checks 3 and 4.** Drop `project_ids[]`, list the sessions, and keep those whose `claude_project_id` matches a project you want. This fallback is not a full substitute, because the list without the filter leaves out some sessions.